**Focused MCP servers and tested instructions**

Suppose a Model Context Protocol (MCP) server concentrates on one area, such as code generation, data analysis or document management. Its developer can give users instructions that have been tested thoroughly and that use the server's tools effectively. That kind of specific focus is the setting in which MCP prompts, the instruction templates a server defines for clients, are particularly valuable.